**Telling queued prompts from turn-starting prompts in Claude Code telemetry**

A prompt in Claude Code can begin a new turn, or it can wait in the queue and be picked up during a turn, as happens with a message sent while Claude runs tool calls. Both cases are logged as `claude_code.user_prompt` OpenTelemetry events. The queued kind is marked `"mid_turn"`, and the turn-starting kind has no marker. That marker lives in the `delivery.mode` attribute, which needs Claude Code v2.1.324 or later.